**I'm writing my first MCP client. How can it hear about things happening on the server when it hasn't asked a question, like the tool list changing?**

Send a `subscriptions/listen` request. In the Model Context Protocol (MCP) 2026-07-28 specification, this request, typed as `SubscriptionsListenRequest`, goes from the client to the server and opens a long-lived channel. The client receives notifications over that channel outside the context of any specific request.

You choose what arrives through the `notifications` object in the request's `params`; for example, `"toolsListChanged": true` opts in to tool list changes. The server MUST NOT send notification types that the client has not explicitly requested, so list every type you want on the stream.